Amara is writing one error handler for an insurance broker's note-management service and wants a complete list of the failure types to cover.

For the beta Memories API of Claude Managed Agents, that list is `BetaManagedAgentsErrorObject`, a union of 12 error types. Nine are general: `BetaInvalidRequestErrorObject`, `BetaAuthenticationErrorObject`, `BetaBillingErrorObject`, `BetaPermissionErrorObject`, `BetaNotFoundErrorObject`, `BetaRateLimitErrorObject`, `BetaGatewayTimeoutErrorObject`, `BetaAPIErrorObject` and `BetaOverloadedErrorObject`.

Three more carry the Managed Agents prefix. `BetaManagedAgentsMemoryPreconditionFailedErrorObject` has type `"memory_precondition_failed_error"` and means that a request's precondition doesn't hold. `BetaManagedAgentsMemoryPathConflictErrorObject` has type `"memory_path_conflict_error"` and means that a path is taken or overlaps another memory's path. `BetaManagedAgentsConflictErrorObject` has type `"conflict_error"` and an optional `message` string. Amara gives her handler one case for each of the 12.